A QA lead testing a cross-platform video app suspects that the app's own layer and the native code beneath it sometimes disagree about what is happening in a call. She asks whether this deserves a place on the team's checklist.

The Zoom plugin's Video SDK Flutter preflight runbook, found in the anthropics/knowledge-work-plugins repository on GitHub, says that it does. Under its first step, confirming the integration surface, it states: "Wrapper platforms require JS/native bridge synchronization checks." A wrapper sits over the native SDK, and the bridge is the link between the two sides that has to stay in sync.

The runbook places this check next to confirming that the app is a Video SDK custom session flow and that session events drive its UI and state. The lead can therefore schedule it in the preflight pass, before any deep debugging.